New areas of interest can join the agenda of the Model Context Protocol (MCP) Security Interest Group as the group identifies them, and the items written down at any moment do not cover everything the group may discuss. What they do show is the agenda as it currently stands. The group's charter records these items under the name discussion topics.